Yusuf is new to Claude Code and has no particular add-on in mind. He wants to see what's available for his mobile app work without leaving the terminal, and so far he has been guessing names.

The `/plugin` panel is built for browsing. In an interactive Claude Code session, he runs:

```
/plugin
```

The **Discover** tab lists the plugins from his marketplaces, which are the plugin catalogs Claude Code knows about. By default that includes Anthropic's official one, `claude-plugins-official`, which Claude Code adds for him. The tab is searchable, so Yusuf can type a term rather than scroll through everything. If he later adds another marketplace with `/plugin marketplace add <owner>/<repo>`, its plugins become part of what **Discover** lists.